**`status.storedVersions` on the Agent Sandbox CRDs**

`.status.storedVersions` on the Agent Sandbox custom resource definitions (CRDs) shows whether a Google Kubernetes Engine (GKE) cluster that runs self-hosted Claude Managed Agents still uses the `v1alpha1` API. Print it for sandboxes:

```bash
kubectl get crd sandboxes.agents.x-k8s.io -o jsonpath='{.status.storedVersions}'
```

Repeat the command for `sandboxclaims`, `sandboxtemplates`, and `sandboxwarmpools`. Those three names take a different suffix, `.extensions.agents.x-k8s.io`. If `v1alpha1` appears in the output, the sandboxes need to migrate to `v1beta1`.